The maker of a code-audit product wants whole-repository scans to fan out and finish sooner, and he is hunting for the endpoint that kicks off such a job.

Dynamic workflows in Claude Managed Agents (beta) cover this, and no API call starts one. With `"workflows": {"type": "enabled"}` in the agent's `multiagent_20261001` block, the agent can write a workflow, a program that runs many agents in phases. The server executes it in the background as a workflow run. The agent starts a run when its `system` prompt says the task calls for one: work with many pieces, parallel work, or a long task that should finish sooner.

He therefore adds a `system` line saying that scanning a whole repository calls for a workflow run. Once a run is going, he follows it by its phases and can read each of its threads. The `multiagent_20261001` type isn't accepted on Amazon Bedrock.